About 100 tokens separate two ways of telling Claude how to pull text from a PDF. The longer one, near 150 tokens, uses prose to cover the file format, the need for a library and a pip install. The shorter one, near 50 tokens, says "Use pdfplumber for text extraction" and shows Python code:

```python
import pdfplumber

with pdfplumber.open("file.pdf") as pdf:
    text = pdf.pages[0].extract_text()
```

Assuming that Claude understands PDFs and libraries is what lets this concise Agent Skill section take roughly a third of the space.